To tell an MCP client that low latency matters most for a sampling request while cost does not matter, a server gives speed a value of 1 and cost a value of 0:

```json
{"speedPriority": 1, "costPriority": 0}
```

Intelligence and capabilities are rated on the same scale through `intelligencePriority`, with 1 as the most important factor and 0 as unimportant. All three numbers belong to `ModelPreferences`, the advisory model selection object that Model Context Protocol version 2026-07-28 defines and deprecates (SEP-2577).